**Q: What goes in the `<planning>` block Claude writes in the Cookbook's synthetic test data recipe?**

A: In the Claude Cookbook's Python recipe "Generate synthetic test data for your prompt template", Claude is asked to do two things there before writing a test case. It summarizes the goal of the prompt template. Then, for each variable (a `{{NAME}}` placeholder), it considers who would supply the value in production and what length, format and tone would be realistic.

In the sample run with `claude-sonnet-5-5` on the Acme Corporation support bot template, Claude planned `DOCUMENTS` as policy text supplied by the company or a developer, several hundred words long, in a neutral, professional tone. It planned `QUESTION` as a casual message typed by a customer, one to a few sentences long.